# Letter to a new teammate on our Claude Fable 5 research agent

Welcome aboard. Our agent runs unattended across several projects at once, and a few of its prompt choices will make more sense with the background.

You will notice that every request says who the work is for and what the result enables. The pattern is "I'm working on [the larger task] for [who it's for]. They need [what the output enables]. With that in mind: [request]." Claude Fable 5 tends to do better with the intent stated than when left to infer it, particularly in long-running work spanning multiple workstreams.

The agent keeps Markdown notes, since Claude Fable 5 performs particularly well when it can record lessons from earlier runs and consult them. We seeded ours by having it reflect on past sessions, use subagents to find core themes and lessons, save them in a named folder and reference that folder from then on.

Nobody monitors the runs, so the system reminder starts:

```text
You are operating autonomously. The user is not watching in real time and cannot answer questions mid-task, so asking "Want me to…?" or "Shall I…?" will block the work.
```

It lets the model proceed without asking on reversible actions that follow from the original request.

Our loop currently has to show the model a context-budget count, which is better avoided, so we add: "You have ample context remaining. Do not stop, summarize, or suggest a new session on account of context limits. Continue the work."

We have no `send_to_user` tool, the client-side tool that displays a message verbatim mid-task. The agent only narrates routine progress, where its own summaries are typically adequate. If users ever need verbatim content or direct replies mid-task, add the tool together with a system prompt instruction to call it between tool calls, for user-facing content only.